Found in a final binder candidate, a liability costs a redesign or a caveat; found at round one, it costs nothing. So argues Anthropic's binder-gauntlet skill (anthropics/life-sciences), which has Claude screen the shortlist at each selection or refinement round and choose what to keep, drop, mutate or redesign. The screen covers sequence liabilities, especially labile interface motifs, A280 measurability, pI and charge patches, hydrophobic patch on the non-interface face, low-complexity or poly-residue runs, a self-association co-fold and designability/sequence recovery. For the current top N it adds a monomer refold, the partner-superposition blocker test and out-of-objective re-prediction with pose agreement.